# Lab log: verifying two Claude API workspaces before a ZDR cutover

This sample log follows a team on the Claude API that has two workspaces: `eligible`, for end customers who qualify for zero data retention (ZDR), and `standard`, for those who don't.

**Entry 1, routing.** We sent one request through each workspace. ZDR access wasn't on yet, so we chose a model with no data retention requirement. In both responses, the `anthropic-workspace-id` header equaled the ID of the intended workspace.

**Entry 2, retention settings.** Our organization admin opened the Data retention page in the Claude Console at platform.claude.com/data-controls/retention and picked each workspace from the dropdown menu at the top (not every page has one). `standard` showed standard (30-day) retention, and `eligible` didn't. This inspection is necessary because a wrong setting produces no error. Had `eligible` shown standard retention, the next step would have been contacting the account team.

**Entry 3, access test.** We sent one request through `eligible` to a model our terms cover, and it failed. Until access is on, this request returns a `404` or the model-specific data retention `400` error. Someone proposed enabling 30-day retention in `eligible` to make the error go away. We rejected that, because this workspace must not have it. An error that persists goes to the account team.

**Entry 4, retest.** The same request later succeeded.

**Entry 5, cutover order.** With access on, we mark eligible end customers on their user profiles first and move their traffic to `eligible` second. No end customer hears that ZDR applies until four things are true: access is on, their eligibility is recorded, they're marked, and their traffic has moved.